`temperature`, `top_p`, and `top_k` are three request parameters to leave out when calling Claude Haiku 5.5 (`claude-haiku-5-5` on the Claude API). The guidance covers all three names equally: omit them from the request. The `effort` parameter is a separate setting that the model does support. It controls the depth of adaptive thinking, the mode in which Claude Haiku 5.5 decides when and how much to think, and it defaults to `medium` on the Claude API.